# Why GitLab chose the Claude Enterprise plan

Anthropic's case study on GitLab sets out several considerations around the software company's adoption of the Claude Enterprise plan, also called Claude for Work, for its internal teams.

Trust in the vendor was one. GitLab was impressed with Anthropic's commitment to data privacy and user protections. Taylor McCaslin, GitLab's product lead for AI and ML tech, said: "We agree with Anthropic's focus on alignment, trust, and safety, that all felt incredibly aligned and ready for business at scale."

The qualities of Claude itself also mattered. The case study says that Claude's advanced capabilities and human-like communication style influenced the decision, without naming a model version. It lists the expanded context window, the amount of text a model can take into account at once, among Claude's key advantages. In McCaslin's words: "It's a game-changer. I can have extensive conversations with Claude while maintaining the context of the entire chat."

McCaslin also saw value in using internally what GitLab offered to others. Focused on getting Claude to team members in departments from engineering to marketing, McCaslin explained: "By using the same Claude models internally that we offer externally, we're better able to build AI solutions that we trust and use ourselves."

Access control helped once the rollout began. Features like SSO (single sign-on) greatly streamlined the process, according to the case study, and made it easier and more secure to control which team members could use Claude.